Two stages are on the whiteboard at a moving company: a throwaway trial in which Claude calls a crew-assignment tool on a developer's desktop, and later a real rollout for dispatchers. The developer wonders whether one recipe serves both.

It takes two recipes. MCP tunnels on Claude Platform, which are in research preview, connect Claude to a private MCP server. For the trial, the quickest route is the quickstart: Docker Compose with manual credential provisioning. In practice, she leaves **Set up programmatic access** switched off when she creates the tunnel in the Claude Console, then copies the tunnel's **Domain** and **Token** from the **Connection** section by hand.

The quickstart targets local testing. When the dispatchers are ready to depend on the tool, she moves to one of the production guides, Deploy with Helm or Deploy with Docker Compose.